**Decision Guide: Choosing a Triage Class and a Deadline Type at Intake**

The client-intake skill in Anthropic's claude-for-legal legal-clinic plugin has Claude classify a new law school clinic matter in two ways: one triage class for the case, and one `type` value for each deadline. These questions reproduce the choices.

**Which triage class fits?**

- Is a deadline days away, is safety at issue, or is irreversible harm imminent? The class is **Urgent**.
- Is a deadline weeks away, with harm ongoing but not immediately irreversible? The class is **Time-sensitive**.
- Is there no immediate deadline? The class is **Standard**, and the matter can queue normally.
- Does the issue fall outside the clinic's practice areas? The class is **May be out of scope**, which flags it for referral assessment.

Whichever applies, the class feeds triage and is not a decision to accept the case.

**Which deadline type fits?** Each `/legal-clinic:deadlines --add` block, the command that passes a deadline to the plugin's deadlines skill, selects one value from this list:

```
type=[response|hearing|statute-of-limitations|discovery|cure-period|filing-window|notice|other]
```

**Where does each answer go?** The class appears under the intake summary's Triage heading beside any driving deadline, and the command blocks appear directly after it under Deadlines to log. Ahead of them the template places Bottom line, Client's situation in the client's own words before legal categorization, Legal issues identified (primary issues plus cross-practice-area flags), a Key facts table of fact, source and documentation, and Conflict check. Following them are Jurisdictional notes, Supervision flags, Verification prompts for the student, and a final heading, What this summary does NOT do.